A warehouse software vendor already runs a server that exposes stock lookup tools over MCP at a URL. The team is building an inventory agent and needs to tell it where that server is.

In Claude Managed Agents, the server is declared on the agent, through the `mcp_servers` parameter of `client.beta.agents.create` in the Python SDK. The entry below has a `type` of `"url"`, a `name`, and the server's `url`:

```python
agent = client.beta.agents.create(
    name="MCP Agent",
    model="claude-opus-5-6",
    mcp_servers=[
        {"type": "url", "name": "my-tools", "url": "https://my-mcp-server.example.com/sse"},
    ],
    tools=[
        {"type": "mcp_toolset", "mcp_server_name": "my-tools"},
    ],
)
```

The name `my-tools` is how the `mcp_toolset` entry refers back to the server. Authentication stays out of the declaration and goes in a vault that the session attaches. Create the agent once during setup and store its ID for later sessions.